**Q: I came across something called Xweather API & Maps in the Claude marketplace. What is it, and what does it cover?**

Xweather API & Maps is a plugin, and its listing in the Claude marketplace names four Xweather products as its scope. Those four are the Xweather Weather API, Raster Maps, MapsGL and Webhooks. Anyone deciding whether the plugin is relevant to a project can check it against that list: the work should involve the Weather API, Raster Maps, MapsGL or Webhooks from Xweather. The plugin's name mentions only the API and maps, so Webhooks is the product that is easiest to overlook, but the listing includes it alongside the other three.